# What a Check for Understanding Is in the `k12-check-for-understanding` Skill

Anthropic's GitHub repository anthropics/k12-teacher-skills holds the agent skills included with Claude for Teachers. One of them, `k12-check-for-understanding`, builds a Check for Understanding (CFU) for a math topic or standard that a teacher is about to teach or has just taught.

A CFU has two parts. The first is a set of 1–3 targeted formative items. Their distractors, the incorrect answer choices, come from documented student misconceptions. The second is a teacher guide that takes each likely response and routes it to a specific next instructional step.

The small size is deliberate. The skill describes a CFU as "a five-minute read of where a class is, not an assessment event." A teacher reads it for what it reveals and does not score it. For that reason the skill treats a quiz, a test, a practice set or a bare answer key as a different job.

The scope is narrow as well. A standard holds several separable ideas, which the skill calls learning components, and the skill reasons that scoping a check to one of them gives more actionable signal. In Step 3 it instructs Claude to review every component that was returned, if any are available, and to choose the most assessable one. That component has three qualities:

- It is a genuine decision point in student understanding.
- It can be probed with 1–3 items.
- It separates students at different levels of understanding.

The skill is licensed under Apache-2.0. Its 2026 copyright is held by Anthropic, PBC and Learning Commons, and the complete terms are in the LICENSE and NOTICE files.